`/changelog` is the name that Claude Code 2.1.345 gave to the former `/release-notes` command. It shows what's new since the user's last update and can be searched, and the old name continues to work. In the same version, `claude login` and `claude logout` stopped starting a session and began pointing users to these commands instead:

```bash
claude auth login
claude auth logout
```